**`baa_confirmation_required` came back from the Admin API. Which request parameter clears it?**

The fix happens in the Claude Console. This error code can appear in `error.details.error_code` when you attach a Google Cloud Storage bucket to a workspace for Enterprise Frontier Safeguards (EFS, in beta) and your organization has a Business Associate Agreement (BAA).

To resolve it, turn on EFS in the Claude Console and select the checkbox about protected health information. The failed attach request left things as they were, unless its `message` lists changes that were saved.